Waiting up to a day for answers is worth half the token bill on Claude Platform. A developer who accepts results at an unspecified moment within 24 hours pays 50% less per token, whether or not the token was cached. The feature that offers this deal is the Batch API. Before moving a workload over, confirm that it does not depend on Claude Managed Agents sessions, message threads, or fast mode, since none of them can be batched.